The `matter-update` skill in the claude-for-legal litigation-legal plugin loads its context from four files, each with a distinct role:

```
~/.claude/plugins/config/claude-for-legal/litigation-legal/matters/_log.yaml
~/.claude/plugins/config/claude-for-legal/litigation-legal/matters/[slug]/history.md
~/.claude/plugins/config/claude-for-legal/litigation-legal/matters/[slug]/matter.md
~/.claude/plugins/config/claude-for-legal/litigation-legal/CLAUDE.md
```

The log is where Claude finds the matter's row, and `history.md` is the target for the appended entry. The `matter.md` file serves as a reference and is not to be rewritten. `CLAUDE.md` supplies risk calibration when risk is being re-assessed.